**Q: If I use an incognito chat in Claude, is it wiped the second I close it?**

No. An incognito chat is a temporary conversation that Claude doesn't save to your chat history or to its memory, so it won't appear in your list of past chats. That is different from immediate deletion. Incognito chats are still retained for 30 days by default. The period can be longer if your organization has set a custom data retention setting, which is available for Enterprise plans. "Temporary" therefore describes what you see in your history and what Claude's memory keeps, while the conversation itself remains retained for at least the 30-day default.